Marisol teaches bread baking on a YouTube channel and already uses Claude in her working day. She would like to ask it plain questions about how her channel is doing, and she has no wish for it to edit anything on the channel.

Windsor.ai for YouTube & Video fits both wishes. It is a plugin in the Claude marketplace, made by Windsor.ai, and it brings YouTube channel analytics into Claude through Windsor.ai, using tools built for video. Those tools cover daily views and watch time, top videos, audience breakdowns, traffic sources, a video's retention curve and a comparison of public competitor channels she follows. The plugin is read-only, meaning that it reads analytics and does not make changes. Marisol can get it from its marketplace listing through the "Add to Claude" link.